**Does the reply come out as words?**

Hana writes onboarding material for a customer support team that uses Claude. Her draft diagram shows a question being turned into numbers on the way in, then an arrow labeled "model writes a sentence" on the way out. A colleague asks whether the second half is right.

The diagram is missing a step. A language model such as Claude works in tokens, meaning chunks of text that each carry a numerical ID, and it does so in both directions. Input text becomes a list of token IDs before it is processed. The model's output is also a list of token IDs, and those IDs are then decoded back into readable text.

Hana can fix her slide by making it symmetrical: text, token IDs, model, token IDs, text. The sentence an agent reads is the decoded form of that final list.